**Q: Where do I import the types for what built-in tools return? TypeScript Agent SDK.**

Import them from `@anthropic-ai/claude-agent-sdk/sdk-tools`. That entry point of the TypeScript Agent SDK exports the output types for built-in Claude Code tools, and those types represent the actual response data each tool returns. For example, `BashOutput` describes what the `Bash` tool gives back, and `AgentOutput` describes the result of the `Agent` tool, which runs a subagent.

```typescript
import type {
  AgentOutput,
  BashOutput,
} from "@anthropic-ai/claude-agent-sdk/sdk-tools";
```

Note the `/sdk-tools` suffix: it is a subpath of the same package you install with `npm install @anthropic-ai/claude-agent-sdk`.